"I'm tired of copying the same progress-checking logic into every tool," says Kenji, who maintains repository transformation tools behind a Model Context Protocol (MCP) server. He also wants users to keep chatting while a migration runs.

SEP-1686, the MCP Tasks proposal created 2025-10-20, stated that it directly supported this need for code migration workflows: one common pattern shared by many tools. Tool state is polled natively at the data layer, so a tool can move to the background without blocking other tasks in the chat session, while polling and result retrieval stay deterministic.

In that design, servers and clients supporting task-augmented requests must declare a `tasks` capability during initialization, and requestors mark a request with the `modelcontextprotocol.io/task` key in `_meta`. SEP-1686 documents the experimental feature of the `2025-11-25` specification; the draft specification relocates tasks to the `io.modelcontextprotocol/tasks` extension (SEP-2663).